**`BetaAutoResumeMiddleware` and its counterparts**

Each of these Anthropic SDK helpers resumes Resumable Messages turns (a Claude API beta) automatically:

| Language | Helper |
|---|---|
| Python | `BetaAutoResumeMiddleware` |
| TypeScript | `betaAutoResumeMiddleware()` |
| C# | `BetaAutoResumeHandler` |
| Go | `betaresumption.WithResumes()` |
| Java | `BetaAutoResumeInterceptor` |
| Rust | `beta_max_resumes()` |

The helper is passed when the client is created, along with a limit on how many resuming requests each turn may use.